# Runbook: JWKS polling has paused for a federation issuer

Anthropic runs a poller that fetches the JSON Web Key Set (JWKS), the signing keys, of an external OIDC identity provider registered with the `anthropic_federation_issuer` resource in the Anthropic Terraform provider (public beta). These steps cover a pause in that polling.

1. **Confirm the pause.** Read `jwks_polling_disabled_at`. A value in this read-only attribute means the poller stopped polling the issuer after repeated fetch failures.

2. **Read `poll_status`.** This read-only attribute holds the live polling state. Its `consecutive_failures` counts the fetches that have failed in a row since the last success, `last_fetched_at` tells when the last successful fetch completed, and `next_poll_at` gives the next scheduled fetch, or null if polling is paused. Both single-issuer retrieval and list responses populate it, for archived issuers as well. Expect the whole attribute to be null, typically, for inline-key issuers (they are not polled), before polling has started, or while the status is temporarily unavailable.

3. **Review the fetch settings.** When the discovery URL is not the same as `issuer_url`, `jwks.discovery.discovery_base` is the place to set it. A custom CA in PEM format for TLS verification of the fetch goes in the optional `ca_cert_pem`, available under `jwks.discovery` and `jwks.explicit_url`.

4. **Fix the upstream JWKS endpoint** before resuming.

5. **Re-enable polling.** Send `jwks_polling_disabled: false` through the issuer update endpoint (POST). If the issuer backs a rule with any scope other than `workspace:developer` or `workspace:inference`, an OAuth caller cannot send this field, and a Console session has to be used.